An operations analyst has a script that adds meeting notes to the bottom of a Notion page, and he now needs it to correct a typo in a line it added earlier. He wonders whether adding and editing take the same JSON.

They differ in one field, according to the notion-api skill in Anthropic's claude-tag-plugins repository. Appending goes to `PATCH /blocks/{id}/children`, and each element of `children` must carry `type` plus the payload key of the same name:

```json
{"type": "paragraph", "paragraph": {"rich_text": [{"text": {"content": "Budget approved"}}]}}
```

Updating goes to `PATCH /blocks/{id}`, and there `type` is omitted:

```json
{"paragraph": {"rich_text": [{"text": {"content": "Budget approved Friday"}}]}}
```

The update endpoint cannot change a block's `type`, so an existing paragraph stays a paragraph and only its content is edited.